The Deid plugin for Claude, which replaces names and other personal information in a document with placeholders before Claude receives the text, is made by roselabs. Its marketplace listing shows the developer tier as Verified. According to the listing, Verified plugins come from developers whose identity Anthropic has verified, so the label describes a check on who the developer is.